**Why Anthropic can diagnose a refused token without seeing it**

A timestamp and a connection name suffice for Anthropic to locate the log entry behind a failed federated request, and that entry states the reason a token was refused or never issued. For that reason, someone escalating a problem with a gateway, AWS role, Google Cloud identity, or authorization server connected through Claude Tag federated agent access gives the Anthropic account team those two details, the time including its time zone, and must never send the token itself.